**`workspaces.members.add()` after `workspaces.create()` (Python)**

`client.beta.organization.workspaces.members.add()` grants a user membership in a workspace through the Claude Admin API. Its first argument is the workspace ID, followed by `user_id` and `workspace_role`. For a brand-new workspace, that ID comes from the object returned by `workspaces.create()`, which takes a `name`.

```python
ws = client.beta.organization.workspaces.create(name="Production")
client.beta.organization.workspaces.members.add(
    ws.id, user_id="user_...", workspace_role="workspace_developer"
)
```

Both methods are in Anthropic Python SDK releases from August 26, 2026 on.